# Dialogue: two engineers pick an MCP connector version

**Priya:** I'm wiring our Python reporting bot to a remote MCP server through the Messages API's MCP connector. It's in beta, so which header turns it on?

**Tom:** There are three to choose from, and each starts with `mcp-client`: `mcp-client-2025-11-20`, `mcp-client-2026-09-15` and `mcp-client-2026-11-21`. Every one enables a different version of the connector. What does the bot need?

**Priya:** The server draws charts, and I want them.

**Tom:** That settles it. Only `mcp-client-2026-11-21` delivers images from MCP tools, and the other two don't. Expect gaps even then, because the API leaves some images out. Also connect only a server you trust: an image reaches Claude before your code can inspect it, and it can contain text meant to steer Claude.

**Priya:** I also want to pin the tool list, so that the server's tools stay fixed during a conversation. Do I add the September header for that?

**Tom:** No. Pinning works under both `mcp-client-2026-09-15` and `mcp-client-2026-11-21`, so you already have it. The one without it is `mcp-client-2025-11-20`, which has neither pinning nor images. Send a single MCP header. Combining `mcp-client-2026-11-21` with another `mcp-client` header gets you a 400 error.

**Priya:** And where does the name go?

**Tom:** First confirm that your platform accepts that header. In the Python SDK, it goes in the `betas` list of `client.beta.messages.create`:

```python
betas=["mcp-client-2026-11-21"]
```

Over raw HTTP, it is the value of the `anthropic-beta` header, and betas for other features join it there, separated by commas.